Two automations at a freight company return raw, full-resolution screenshots to Claude. The one that checks carrier websites gets its screenshots refused, while an older desktop one runs but clicks in the wrong places.

The tool version explains the difference. With `computer_toolset_20260801` or `browser_toolset_20260801`, the Claude API rejects a screenshot over the model's image limits when it comes back as a `tool_result`, and no resize takes place. With earlier computer tool versions, the screenshot is downscaled like any other image, so Claude's coordinates refer to the smaller copy.

One fix covers both automations. Resize each screenshot to fit the model's limits before returning it: 2576 px on the long edge and 4784 visual tokens on Claude 4.7 and later models, 1568 px and 1568 visual tokens on all others. Then scale Claude's coordinates back to the real screen before clicking.